Night after night, a cron-scheduled deployment in Claude Managed Agents (beta) fires on time and fails to create a session, yet it never pauses. If its deployment run records show `session_creation_rejected_error` and the deployment has async tools enabled, the runs may be failing because they can't have those tools. This failure leaves the schedule active, so the cycle can repeat at each occurrence. The remedy for repeated failures of this kind is a deployment update that sets `async_tools: {type: "disabled"}`.